**Q: How can I tell my Okta SSO setup for Claude really works before announcing it to the company?**

There are two checks. If you enabled SCIM provisioning, which is available on Claude Enterprise plans and eligible Console organizations, look at the provisioning logs and confirm that people were successfully created in Claude. Skip that check if SCIM isn't enabled, as on a Team plan. Next, have a test user go through single sign-on from start to finish and verify that they land in your organization's workspace. The test user should be assigned to the Claude app in Okta's **Assignments** tab, either individually or through an Okta group.